**Memo: the case for summarizing our contract backlog with Claude**

To: Head of Legal Operations
From: Engineering

Our backlog of contracts is growing faster than reviewers can read it, so we propose building a summarization system on Claude, a large language model (LLM).

Five signs point toward using an LLM such as Claude for legal summaries. A team may want to review many documents efficiently and affordably, to extract key metadata automatically, to receive summaries that are clear, concise and standardized, to have precise citations in those summaries, or to speed up legal research. The first sign describes our situation most closely.

Manual review at large scale can consume a great deal of time and money. Claude can work rapidly through vast amounts of legal material and summarize it, which significantly reduces both the time and the expense. That benefit is particularly valuable where efficiency is crucial, as in due diligence, contract analysis and litigation discovery. Our backlog is a contract analysis job.

If you agree that the fit is good, we need two things from your team before we build anything:

1. **The details to extract.** Tell us which information each summary must contain.
2. **The success criteria.** Tell us which qualities you will use to judge whether a summary is good.

Engineering does not have to start from a blank page. The Claude Cookbook has a summarization recipe with an example legal summarization implementation at https://platform.claude.com/cookbook/capabilities-summarization-guide, and we plan to study it while your team works on the two items above.